A backend developer at a small logistics firm writes most of her services in Python and has started working in Claude Code. She wants her coding sessions there to include type checking, and she would prefer an established checker from a known maker.

The Claude marketplace lists a plugin for this called Pyright LSP. It integrates Pyright, Microsoft's high-performance static type checker for Python, into Claude Code. Pyright runs there as a Python language server, and the listing gives its purpose as type checking and code intelligence. To set it up, she installs Pyright LSP. The language server then activates automatically when she opens Python files, and the listing says Claude will use Pyright diagnostics to identify type errors.